In a Cowork cloud session that is not in auto mode, a flagged action by Claude in Chrome on an approved site prompts the user rather than being refused outright; the flag comes from the safety classifier, and the exception is when managed settings apply. With auto mode on, prompts for shell commands or subagents either wait or get denied, since a `PermissionRequest` hook cannot approve them. Both behaviors date from Claude Code 2.1.299, released October 14, 2026.